**Q: Claude's monthly recap is a paid feature, right? I assumed my company's Team plan gets it and my personal Free account doesn't.**

It works the other way around. Claude's monthly recap, which shows how you work with Claude each month, is available on the Free, Pro, Max, and Ultra plans, and it is not available on Team or Enterprise plans. Your personal Free account qualifies and your company's Team plan does not. One condition applies on all four eligible plans: memory has to be turned on. Anthropic also said in its changelog entry that the recap was rolling out, so an eligible account with memory on might not have had it yet.